A scheduled task in a Claude Enterprise organization may pause for approval, or complete without certain connector tools, when the member's custom role requires confirmation for every call to those tools. This happens for cloud scheduled tasks, and also for those on a member's computer once Claude Desktop is up to date, with Claude Code routines as the exception. The connector permission level behind it is "Always ask," which keeps the tools usable but takes "Always allow" out of the member's personal approval menu.